**Q: Code review flagged the Claude API key string in our config module. It authenticates fine today, so what's the actual risk?**

A key written into code can leak, and a leaked key can end in a 401 `authentication_error` on your Claude API calls. A revoked or deleted key is one of the causes of a 401, and that status is not retryable.

Move the key out of the module and into an environment variable:

```bash
export ANTHROPIC_API_KEY="your-key"
```

While you're there, check whether `ANTHROPIC_AUTH_TOKEN` is also set. When both exist, the API key wins over the token, so a stale key fails even if the token is valid. Unset whichever one you don't mean to use.